While writing a handler for bulk recipe descriptions generated by Claude, a developer at a meal-kit company wonders how many kinds of outcome a single request can have. She wants a branch for each one. In the Claude API's beta Message Batches API, where a Message Batch is a group of Message creation requests, the processing result for one request is a `BetaMessageBatchResult`. It is one of four types:

```
BetaMessageBatchResult = BetaMessageBatchSucceededResult or BetaMessageBatchErroredResult or BetaMessageBatchCanceledResult or BetaMessageBatchExpiredResult
```

The names mark the four outcomes: succeeded, errored, canceled and expired. Because the result describes an individual request, her handler checks the type for each recipe and needs four branches to cover every case.